Staff turnover does not break plugin automation in a Claude Enterprise organization, since the credential behind Plugins API calls is the organization's property and remains valid once its creator has gone. That durability is also a reason for care: keep it out of source control and do not hand it to others. To obtain one, the primary owner opens claude.ai, goes to **Organization settings**, and selects **API**. The credential created there is an Enterprise Admin API key.